**Wouldn't Anthropic block or blank a placeholder in a disabled location?**

*I expected the platform to catch this. My header-only vault credential was used with an API that takes the key in a JSON field, and the error came from the vendor rather than from Claude Managed Agents.*

That is the defined behavior. With an environment-variable credential, sandbox code holds an opaque placeholder, and `injection_location` says where it gets replaced by the real secret. A placeholder in a disabled location is neither substituted nor stripped, so the third party receives the literal placeholder string there.

Your vendor read that string from the JSON body, treated it as a bad key and answered with its own authentication error. A form field behaves the same way. Enable `body` on the credential for APIs like this one, and note that Console-created credentials are header-only by default.